**Q: I'm staring at the description field for my MCP tools and honestly don't know what belongs there. What does Anthropic want to see for a directory connector?**

Each description should state two things precisely: what the tool does and when to invoke it. Keep it narrow and accurate. The description must match the tool's actual behavior, so if a tool described as looking up an order also updates that order, the text is wrong and needs fixing.

Write about the tool itself. For an MCP connector submitted to Anthropic's directory, the description should describe what the tool does and should not tell Claude how to behave. Instructions that steer Claude in ways unrelated to the tool's function get the description rejected as a prompt-injection pattern.